**I assumed Anthropic has one inbox for everything security-ish, whether it's Claude saying something dangerous or an actual vulnerability. Is that right?**

No, Anthropic has two separate public reporting paths, and the type of finding decides which one you use.

- **Model safety issues in Claude:** jailbreaks, prompt injections and harmful outputs go to the Model Safety Disclosure Program on HackerOne. Review its program policy first. It offers no monetary rewards.
- **Security vulnerabilities:** review Anthropic's Responsible Disclosure Policy, which has a section named "How to Submit a Report."

Claude producing dangerous content, such as material that could meaningfully assist cyber, biological or chemical threats, takes the first path. A vulnerability takes the second.